**Q: I manage our Anthropic organization with Terraform. Is there a way to read our rate limits from inside a configuration?**

Yes. The Anthropic Terraform provider, installed from the source address `anthropics/anthropic` and in public beta, has a data source called `anthropic_rate_limits`. It returns your organization's rate-limit entries in `items`, a read-only list.

No argument is required. Three optional arguments narrow the result: `group_type` filters by the kind of rate-limit group, `model` filters to the entry containing one model, and `max_items` caps how many entries are fetched.

```hcl
data "anthropic_rate_limits" "all" {}

output "rate_limits" {
  value = data.anthropic_rate_limits.all.items
}
```

Because the provider is beta pre-release software, Anthropic warns that breaking changes may require updates to your configuration.